To count how many requests in a finished Claude message batch succeeded, a C# program needs to visit every result and look at its outcome. Each result from the Message Batches API offers `Result` for the outcome and `CustomID` for the request's label. The Anthropic C# SDK delivers these items asynchronously, so the loop is written as `await foreach` over `client.Messages.Batches.ResultsStreaming(batch.ID)`.

```csharp
var succeeded = 0;
await foreach (var item in client.Messages.Batches.ResultsStreaming(batch.ID))
{
    if (item.Result.TryPickSucceeded(out var ok))
    {
        succeeded++;
    }
}
```